The user's role, who is using the plugin and which integrations are available get recorded early in litigation-legal setup, right after the interview's opening. Claude is told to write them into the plugin config under the headings `## Role`, `## Who's using this` and `## Available integrations`. It is also told to add `## Outputs`, which holds the work-product header rule as given in the CLAUDE.md template. The instruction is part of the `/cold-start-interview` skill in Anthropic's anthropics/claude-for-legal repository.